A developer comparing the cost of two Claude configurations on an eval needs numbers that reflect the configurations themselves. If prompt caching is broken during a run, the recorded cost is inaccurate and the comparison misleads. An eval-driven cost-reduction search therefore begins by verifying that the cache is healthy, ahead of any measurement the developer intends to rely on. This opening task is Step 0, the caching health check. It concerns configuration and is not counted among the levers being searched.